**`guzzlehttp/guzzle:^7` in the Anthropic PHP SDK install**

`guzzlehttp/guzzle:^7` is required through Composer in the same command as `anthropic-ai/sdk`, the Anthropic PHP SDK, when setting up OpenTelemetry tracing. A further package, `open-telemetry/sdk`, depends on the application's state: add it if the OpenTelemetry SDK isn't in use yet, in order to print spans to the console.

```bash
composer require "anthropic-ai/sdk" "guzzlehttp/guzzle:^7"
composer require open-telemetry/sdk
```